**Q: Which tools does the Leadfeeder connector give Claude for organizing companies into lists and tagging them?**

The Leadfeeder connector for Claude, which works with data on the companies visiting your website, includes seven tools for lists and tags. Four concern lists: `create_list`, `delete_list`, `add_company_to_lists` and `add_contact_to_lists`. Going by those names, both companies and contacts can be added to lists. Three concern tags: `create_tag`, `delete_tag` and `assign_tags_to_company`. Building and tagging lists is one of the tasks that Leadfeeder's Claude marketplace listing says you can request in plain language, so you can simply ask Claude to make a list and tag the companies on it.